A developer building a coding assistant for a university's programming course wants Claude to run shell commands and edit students' practice files. She starts writing JSON Schemas for both abilities, with a `command` property here and a `path` property there.

That work is unnecessary on the Claude API. The bash tool and the text editor tool are Anthropic-defined and schema-less: their input schema is built into the model, and a developer cannot modify it. Each one is declared with a `type` and a `name` only:

```json
[
  {"type": "bash_20250124", "name": "bash"},
  {"type": "text_editor_20250728", "name": "str_replace_based_edit_tool"}
]
```

She must not pass an `input_schema` for either tool. That field belongs to user-defined tools, where the developer supplies a name, a description and a JSON Schema for the inputs.